Accounting conventions, date formats and similar reference material can be in place before the very first Claude Managed Agents session starts. A developer who wants this creates a memory store (the public beta feature that keeps text files across sessions) and pre-loads it from Python. Nothing requires this step. The method for it is `client.beta.memory_stores.memories.create`, and the store's ID goes first, positionally:

```python
store = client.beta.memory_stores.create(
    name="User Preferences",
    description="Per-user preferences and project context.",
)

client.beta.memory_stores.memories.create(
    store.id,
    path="/formatting_standards.md",
    content="All reports use GAAP formatting. Dates are ISO-8601...",
)
```